**Q: I can get Claude to write context for one chunk at a time. Is there an example of doing that for a whole corpus, or do I hand-roll it?**

There is an example. The Claude Cookbook guide "Enhancing RAG with Contextual Retrieval" (September 13, 2024) defines a Python class named `ContextualVectorDB`. It extends the guide's basic `VectorDB` with automatic contextualization during ingestion: as data is loaded, Claude generates a short description situating each chunk in its document, and the chunk is embedded together with that description. This scales the single-chunk step up to an entire dataset, which in the guide was 737 chunks from 9 codebases.

`ContextualVectorDB` is code written out in the notebook rather than something imported from the `anthropic` package. Its entry point for ingestion has this signature:

```python
def load_data(self, dataset: list[dict[str, Any]], parallel_threads: int = 1):
```